The `failed` result points at a mismatch in how an outcome was defined. In Claude Managed Agents (beta), an outcome pairs a `description` of the task with a `rubric` of grading criteria, and `span.outcome_evaluation_end` reports `result: "failed"` when the rubric fundamentally doesn't match the task. A description and rubric that contradict each other are one example. The session then goes `idle`.